The five evaluation dimensions for Agent Skills are triggering accuracy, isolation behavior, coexistence, instruction following, and output quality. An enterprise sets up approval gates for these dimensions before it deploys any Skill, meaning a directory with a `SKILL.md` file that directs Claude through a workflow. Together they cover when the Skill activates, how it works alone and with other Skills, how closely Claude follows it, and what results it produces.